Someone newly put in charge of a nonprofit's Tableau setup wants a basic picture of it: who the users are, how work is grouped into projects and what jobs exist. Before adding anything to Claude, he reads through the tool list of the Tableau plugin in the Claude marketplace.

Among the tools of this plugin, made by Tableau, are three listing tools that fit his questions, plus one token tool:

```
list-jobs
list-users
list-projects
get-oauth-token
```

Matching names to needs, `list-users` corresponds to users, `list-projects` to projects and `list-jobs` to jobs. The fourth, `get-oauth-token`, differs from the others: its name refers to getting an OAuth token rather than listing anything. He records all four names exactly as written, then uses the listing's "Add to Claude" button.